Claude Sonnet 4.5, full ID `claude-sonnet-4-5-20250929`, was retired on Nov 30, 2026. That date applies to the Claude API, Claude Platform on AWS, Claude Models on Google Cloud (Anthropic managed) and Microsoft Foundry, where the model is no longer available. Amazon Bedrock sets its own schedule, and its `bedrock-runtime` still serves Claude Sonnet 4.5.